Two neurologists on a cardiovascular trial disagree about whether a participant's brief episode of weakness counts as the event the study is measuring. The protocol author realizes the draft names the outcome without saying how to recognize it.

The FDA clinical protocol template in the clinical-trial-protocol skill, published in the anthropics/healthcare GitHub repository, addresses this in Section 8.1, Efficacy Assessments. Any definitions used to characterize outcomes should be included and explained fully. The template gives three examples: the criteria for determining that an acute myocardial infarction occurred, the characterization of a stroke as thrombotic or hemorrhagic, and the distinction between a transient ischemic attack and a stroke.

The neurologists' dispute falls under the third example, so the author writes out the distinction in full. Minimizing uncertainty in the interpretation of outcomes is one of the template's stated aims.